Echoing the thread ID back is unnecessary when answering a subagent in a Claude Managed Agents (beta) multiagent session. The request that surfaced on the primary thread names its origin in `session_thread_id`, but the server finds the destination from the ID of the call itself. For an approval, that ID goes in `tool_use_id` on a `user.tool_confirmation` event. For the output of a custom tool, it goes in `custom_tool_use_id` on a `user.custom_tool_result` event.